Getting Claude to summarize according to your standards, and to meet the particular requirements of your legal domain, can be done by changing the model itself. You take a curated dataset of legal documents with corrected summaries and retrain Claude on it, which alters its weights and parameters. The adjusted model is then better adapted to what your domain demands. This retraining is what performing fine-tuning means, and Amazon Bedrock is the one platform through which it can be done today.